**Borderline tier: keep the row and write down why**

Projections for a Claude tier sometimes straddle the line, with some suggesting it could compete on cost and others suggesting it could not. In that situation the tier remains a candidate in the grid of model tiers and effort levels. The team then enters the decision, along with the evidence behind it, into the search's pre-registration. Leaning toward inclusion is deliberate, and both the lean and the written record are features of the cost-plausibility screen.